**I'm writing a parser for the Claude API's telemetry destination test call. What shape does the response have?**

`POST /v1/organizations/telemetry_destinations/{destination_id}/test` returns a `TelemetryDestinationTestResponse` object, which describes the result of one test span sent to a destination. It has two fields. The top-level `type` is `"telemetry_destination_test"`, and `result` says how the test went. A successful test looks like this:

```json
{
  "result": {
    "type": "success"
  },
  "type": "telemetry_destination_test"
}
```

Note that there are two `type` fields. The outer one identifies the object, and the one inside `result` carries the outcome, either `success` or `failure`. A failure result also has an `error` string.